Before adding a hotel plugin to Claude, an operations manager at a design studio keeps a spreadsheet of every tool her team's add-ons expose. She needs the exact names for the new row.

The Wyndham Hotels and Resorts plugin, listed in the Claude marketplace on claude.com, provides four tools:

```
price_check
read_guide
render
search
```

Its listing names these four under "Tools" without describing each one separately. What the listing does describe is the plugin as a whole: users plan trips, discover destinations and compare hotel amenities and prices across Wyndham Hotels & Resorts' portfolio through conversation in Claude, then continue to Wyndham Hotels & Resorts to book directly. She can record the four names along with that summary.